**Q: I'm using Anthropic's bio-research plugin and I've got spatial transcriptomics data. Does its scvi-tools skill have anything on that, and where?**

Yes. The scvi-tools skill in the bio-research plugin, which lives in the GitHub repository anthropics/knowledge-work-plugins, includes a reference file named `references/spatial_deconvolution.md`. Its full path in the repository is `bio-research/skills/scvi-tools/references/spatial_deconvolution.md`, and it is titled "Spatial Transcriptomics Analysis".

The file covers two scvi-tools methods. DestVI handles deconvolution, meaning that it estimates cell type proportions at each spot using a single-cell reference. resolVI builds a spatial model that learns gene expression patterns while accounting for spatial context. Each method has its own step-by-step Python workflow: Part 1 is DestVI deconvolution and Part 2 is the resolVI spatial model.